Farid, a research assistant, has saved his test questions in a file and written the functions that send them to Claude. When he runs his notebook, nothing happens, because the cells only define functions and none of them starts the work.

In the Python evaluation pipeline from the Claude Academy course "Claude with Amazon Bedrock", execution takes two steps. Load the test cases from `dataset.json`, then pass them to `run_eval`, the function that loops over every test case, runs and grades it, and returns the results as a list:

```python
import json

with open("dataset.json", "r") as f:
    dataset = json.load(f)

results = run_eval(dataset)
```

After the call returns, `results` holds one entry per test case with Claude's output, the original case and the score. Farid should expect a wait, because processing a full dataset can take 30 or more seconds even with Claude Haiku.